One browser profile serves two jobs in a streaming-schedule tracker: reading public program guides and managing the team's signed-in account. The TypeScript developer wants Claude Sonnet 5.6 to run a snippet of page script that counts entries in the guides.

The Claude API's browser use tool, which lets Claude drive a browser that the application runs, has a member tool for this, `javascript_exec`. It runs with the page's full privileges, so it belongs only in sessions that hold no credentials. The shared profile fails that test, and the counting job has to move to a separate session with no login.

`javascript_exec` is off by default and is enabled on the toolset entry:

```json
{"type": "browser_toolset_20260801", "configs": {"javascript_exec": {"enabled": true}}}
```

It should be turned on only when the executor, the code that performs Claude's actions, implements it and the task needs it. The signed-in job keeps the default.